Decisions at Hana's startup rarely stay in the official places. As chief of staff she knows the three Slack channels that always carry news, but last month a pricing change was settled in a side channel she never checks, and her hand-written recap missed it.

When she asks Claude for a company newsletter, her prompt can cover both cases. It can name specific Slack channels and also ask Claude to include any other channel where major decisions happened:

```
Pull information from relevant channels in my Slack, such as
#company-announcements, #product-updates, #leadership, and any
other channels where major decisions happened.
```

The named channels point Claude to what she already knows is important, while the last clause leaves room for the ones she can't list in advance. Claude needs the Slack connector for this, which she enables in Settings > Connectors.